"Branded mobile collaboration app" is the first of four scenarios in the React Native reference of the Zoom Plugin's Video SDK skill; the Zoom Plugin is a partner-built Claude plugin for Zoom integrations. For this kind of app on the Zoom Video SDK, the reference gives two directions. Developers build a custom session UI/UX with their own controls, and they use chat together with the command channel for interactions that happen during a session.